**We're on Claude Platform on AWS. What does a curl call to update a user profile look like there?**

The request is a POST to the regional `aws-external-anthropic` host, signed with curl's `--aws-sigv4` option and your AWS credentials. It also carries the session token in `x-amz-security-token` and the workspace in `anthropic-workspace-id`:

```bash
curl https://aws-external-anthropic.$AWS_REGION.api.aws/v1/user_profiles/$USER_PROFILE_ID \
    -H 'Content-Type: application/json' \
    -H 'anthropic-version: 2026-10-21' \
    --aws-sigv4 "aws:amz:$AWS_REGION:aws-external-anthropic" \
    --user "$AWS_ACCESS_KEY_ID:$AWS_SECRET_ACCESS_KEY" \
    -H "x-amz-security-token: $AWS_SESSION_TOKEN" \
    -H "anthropic-workspace-id: $ANTHROPIC_AWS_WORKSPACE_ID" \
    -d '{"external_user_details": {"account_status": "suspended"}}'
```

`$AWS_REGION` appears in both the hostname and the signing string. `$USER_PROFILE_ID` is the profile's `uprof_...` ID, and fields you don't send stay as they are.